**`request_options: {open_telemetry: {conversation_id: ...}}` (Ruby)**

`request_options` is the argument of `client.messages.create` through which the Anthropic Ruby SDK receives an OpenTelemetry conversation ID for a single request. Inside it, the `open_telemetry:` key holds a hash, and that hash holds `conversation_id:` with a string value. The argument stands next to `model:`, `max_tokens:` and `messages:` in the call. This request to `claude-opus-5-6` carries the ID `"conv_42"`.

```ruby
message = client.messages.create(
  model: "claude-opus-5-6",
  max_tokens: 1024,
  messages: [{role: "user", content: "Hello, Claude"}],
  request_options: {open_telemetry: {conversation_id: "conv_42"}}
)
```